A script that holds an API key's ID and needs information about that one key can get it from Anthropic's Admin API, provided the script authenticates with an Admin API key. One thing it will not get back is the key's secret value, which is never returned. The request, meant for programmatic key management, is `GET /v1/organizations/api_keys/{api_key_id}`, and the endpoint is called Retrieve API Key.